**ES256 on a Claude app that I never configured**

*Nobody on our team picked a signing algorithm, yet Sign in with Claude gives us ES256 tokens. Who chose that, and why sign at all?*

ES256 is the starting point for every app in the Sign in with Claude beta. Anthropic signs each ID token that a sign-in produces, and the signature lets your app check that the token is real. Two algorithms exist for this, ES256 and RS256. Your app keeps receiving ES256 signatures until it is switched to RS256 in the Claude Console. Since no one on your team made that switch, ES256 is the expected result.